Hand-building IAM roles for Enterprise Frontier Safeguards (beta) customer-owned storage on Amazon S3 is a copying job with two levels of editing. A trust policy comes over complete from the CloudFormation template and gets one edit, the external ID that **Your own tooling** displays in the Claude Console. Permissions get more edits, since template references give way to your own values such as the KMS key's ARN and the region. For the `transcripts` and `review` roles, find the permissions in `TranscriptsRolePolicy` and `ReviewRolePolicy`.